Reading that a company had analyzed over a million AI sessions, a retired librarian pictured rooms of staff scrolling through people's conversations. He asked his reading group whether that was how it worked.

For its May 2026 study of Claude Cowork usage, Anthropic describes a different method. It gathered the data with a privacy-preserving analysis tool that keeps all user information anonymous. No individual session was read by a human analyst. An automated system assigned the 1.2 million sampled sessions to a 20-category taxonomy of work, and Anthropic worked only with aggregate category-level statistics. That means totals for each kind of work, such as the 16.4% share for content creation and copywriting, instead of the contents of particular sessions. The method appears under "How we measured" in Anthropic's article "How people are using Claude Cowork."